Once a design gets signed off at Adaeze's startup, which sells scheduling software to gyms, an engineer spends days building it again from nothing. As engineering lead, she wants a process in which approval is followed by delivery and the duplicate work disappears.

Wonder's listing in the Claude marketplace describes a workflow with three stages. First, the team brings its product context onto the canvas. Second, it explores and refines the user interface there. Third, it moves approved designs back into production "without rebuilding them." That last phrase is the claim that matters to Adaeze, and it is Wonder's own description of its plugin. Wonder also says that every design on its canvas is real code, built on HTML and CSS, and that Claude can read and write to that canvas. Adaeze can compare these three stages with her team's current handoff to see which steps would change.